**Q: Is there a plugin that gets stock market data into Claude?**

Yes. The Claude marketplace lists a plugin called Financial Datasets, whose tagline is "Access stock market data". Its page is at claude.com/marketplace/plugins/financial-datasets, and you can add the plugin to Claude from there with the "Add to Claude" link. The listing says that Financial Datasets gives Claude structured, real-time stock market data for 27,000+ active and delisted U.S. tickers, the symbols under which stocks trade. The same page names the plugin's tools, among them `get_stock_price`, `get_filings` and `get_news`.